**Q: Does `API_TIMEOUT_MS` cap how long Claude Code lets a whole response stream?**

No. `API_TIMEOUT_MS` limits the wait for response headers, and it says nothing about how long the response streams after they arrive.

It is useful where Claude Code's first-byte deadline (the timer that aborts when no headers arrive) doesn't run, such as on Google Cloud's Agent Platform or Microsoft Foundry. There, a positive value under `300000` retries an unanswered request in less than 5 minutes:

```bash
export API_TIMEOUT_MS=120000
```

Don't set it too low. Keep it above the longest wait for headers and the longest non-streaming request you expect, because a request that needs more time will time out again on each retry.